Grant applications for a community theater are assembled by an agent on Claude Managed Agents. It fills in sections well but sometimes picks a weak overall structure, so the developer wants it to ask a more capable model along the way. She searches the agent's tools for a place to add one.

Managed Agents supports an advisor (beta), a model that gives strategic guidance to the one doing the work. Here it is part of the agent's configuration, not a tool definition. She places this setting in the agent's `multiagent` block, with the advisor model in place of the dots:

```
"advisor": {"type": "enabled", "model": ...}
```

The session's primary thread can then consult that model mid-turn. Advice shows up as thread events on the session's event stream, and the setting has no `max_uses`, `max_tokens` or `caching` options.